The `tools` argument of an `anthropic_beta_agent` resource is where Terraform users disable built-in tools of Claude Managed Agents (beta). Names serve as keys in this format: `agent_toolset_20260401` keys the toolset, and each element of `configs` is keyed by a tool name. This value switches off both web tools:

```hcl
tools = [
  {
    agent_toolset_20260401 = {
      configs = [
        { web_fetch = { enabled = false } },
        { web_search = { enabled = false } },
      ]
    }
  },
]
```